/stakeholder-summary is one of the skills in the Commercial Legal plugin for Claude Cowork, a practice-area plugin for legal teams. It translates a contract review into a summary that the business stakeholder will actually read. The skill sits alongside two others in the same plugin: /review, which checks a vendor agreement, NDA or SaaS subscription against your playbook of standard positions, and /cold-start-interview, which writes your team practice profile.